**Q: I wrote `update(id: ..., system: ...)` from memory for a Claude Managed Agents agent in PHP. Is that the correct call shape?**

Two things differ from the standard form. In the PHP SDK (1.0.0 or later), `$client->beta->agents->update()` receives the agent ID first, as a positional argument. After it comes the named argument `version:`, set to the agent's version, typically `$agent->version`. Last are named arguments for whichever fields you are changing, `system:` being one.

```php
$updatedAgent = $client->beta->agents->update(
    $agent->id,
    version: $agent->version,
    system: 'You review pull requests for PHP projects.',
);
```

Managed Agents is a beta feature, which is why the method sits under `$client->beta`. When the call changes the agent, it yields a new version.